**Shared inventory accounts in by_asset mode**

The tres-erp-rule-suggestions skill, part of the TRES Finance plugin for Claude Code, helps users map crypto transactions to accounts in their chart of accounts through ERP rules. For the `by_asset` cost basis mode, where inventory is organized by asset class, the skill states that multiple wallets holding the same asset share one inventory account. That single shared account matches the cost basis pool.